**Requesting more usage after Claude declines work in Slack**

A Slack user whose request Claude turns down over cost can ask their admin for more usage without leaving Slack. The admin's notification states the cause, either the organization's usage balance or the limit, so the admin knows which one to address. The user gets a refusal, not a quietly shortened result, because that is how Claude Tag handles work that would go over a spend limit.